Get Plugin (`GET /v1/organizations/plugins/{plugin_id}`), part of the Claude Plugins API, accepts two kinds of credential. One is an Admin API key with either the `read:plugins` scope or the `read:org_audit` scope. The other is a Compliance Access Key with the `read:compliance_org_data` scope, and that scope is accepted only while the Compliance API is enabled. The Plugins API exists for Claude Enterprise organizations, not for Claude Platform (Claude Console) organizations or those with HIPAA readiness enabled.